`env -u ANTHROPIC_BASE_URL`, placed in front of the Anthropic CLI's logout command, runs it without that variable:

```sh
env -u ANTHROPIC_BASE_URL ant auth logout
```

The logout deletes the active profile's tokens, and adding `--all` deletes every profile. The prefix matters because, from `ant` 2.9.0, logout also revokes the tokens. Revocation happens at the profile's saved `base_url`, or else at `ANTHROPIC_BASE_URL`. Without the prefix, a proxy or gateway named in that variable would get the tokens.